REQUIRED update is one of two gap classes used by the policy-monitor skill of the ai-governance-legal plugin (anthropics/claude-for-legal), the other being ADVISABLE. A gap is classified as REQUIRED when the AI policy makes a commitment that a saved output contradicts, or when an approved use case has no policy coverage and affects external parties. The skill's reason is that not updating creates a material misrepresentation.